**Telling `/add-dir` apart from an SDK add**

*How do I make a Claude Code DirectoryAdded hook run only for directories a person adds, and where do I get the path?*

Use the matcher, which for DirectoryAdded filters on how the directory arrived. The value `slash_command` matches the `/add-dir` command, and `register_repo_root` matches an SDK client's control request of that name.

Alongside the common input fields, the hook receives `directory`, the absolute path of what was added, and `source`, which holds `"slash_command"` or `"register_repo_root"`:

```json
{
  "session_id": "abc123",
  "transcript_path": "/Users/.../.claude/projects/.../transcript.jsonl",
  "cwd": "/Users/my-project",
  "hook_event_name": "DirectoryAdded",
  "directory": "/Users/my-other-repo",
  "source": "slash_command"
}
```

In this input, `directory` is the new repository while `cwd` shows `/Users/my-project`.